Learner drivers using a theory-test trainer see a worked rationale followed by a verdict on each junction scenario. The C# code behind it walks Claude's reply twice, once to gather reasoning and once to gather the verdict, and then stitches the two lists back together.

A single loop is enough. The Anthropic C# SDK returns `response.Content` as `ContentBlock` unions, and each offers `TryPick*` methods that narrow the union to one variant through an `out` variable. Chaining them with `else if` handles thinking and text in the order they arrive:

```csharp
foreach (var block in response.Content)
{
    if (block.TryPickThinking(out ThinkingBlock? t))
        Console.WriteLine($"[thinking] {t.Thinking}");
    else if (block.TryPickText(out TextBlock? text))
        Console.WriteLine(text.Text);
}
```

On Fable 5/5.1/5.2, Mythos 5/5.1/5.2, Opus 4.7+ and Sonnet 5+, `t.Thinking` is empty by default. Sending `new ThinkingConfigAdaptive { Display = Display.Summarized }` as `Thinking` opts in to summarized text.